How many follow-up calls does a patent-landscape tool need when Claude's web research is interrupted? Its developer hard-coded exactly one, and the biggest jobs still come back unfinished.

No fixed number fits. The Claude API might pause its server-side tool loop with the stop reason `pause_turn`, and a continued turn can pause again. Code should read `stop_reason` on every response and keep continuing until a different value arrives, with a cap on continuations like any retry loop has. In the Python SDK, with a cap of five chosen for this tool:

```python
client = anthropic.Anthropic()
tools = [{"type": "web_search_20250305", "name": "web_search", "max_uses": 10}]
messages = [{"role": "user", "content": "Survey recent solid-state battery patents"}]

for attempt in range(6):  # first request plus five continuations
    response = client.messages.create(
        model="claude-opus-5-6", max_tokens=4096, messages=messages, tools=tools
    )
    if response.stop_reason != "pause_turn":
        break
    messages.append({"role": "assistant", "content": response.content})
```

Each paused response stays in `messages`, in order.